Seven principles summarize how a scientist should pick a research problem, according to Anthropic's bio-research plugin. Three concern handling ideas and constraints: Reversal of Polarity, Comparison Shopping, and Fix One Parameter at a Time. The remaining four are Think in Ensembles, Balance Logic and Technology, Systematic Over One-Off, and Dynamic Over Static. The list is given under "Key Principles to Remember" in the Intuition Pumps for Scientific Problem Ideation skill.